**Better first tries, fewer corrections**

Responses that more often land near the target on the first attempt are the payoff claimed for writing manual checks down as Claude Code skills. With fewer corrections to fiddle with, a developer's attention goes to work that no skill can capture. This argument, that encoding more for Claude to follow improves first-try results, closes "Building verification loops in Claude Code with skills", published July 22, 2026 by Claude Code team member Delba de Oliveira.